**`updated_at` as a lower bound on the list endpoint**

`updated_at` is only a lower bound when it comes from the Compliance API's local session list, which covers Claude Enterprise sessions on users' machines. For a session still active at a page boundary or at the upper end of a `created_at` window, it can momentarily lag the true last activity. A new call also becomes queryable only after a short processing delay. Setting `updated_at.gte` to exactly the previous run's time therefore silently and permanently drops a session whose final call was still indexing at that moment.